In `.claude/commands/model-check.md`, the Claude Cookbooks command for validating model usage in pull requests, five IDs illustrate the "superseded" category: `claude-opus-5`, `claude-opus-4-8`, `claude-sonnet-5`, `claude-sonnet-4-6` and `claude-fable-5`. Superseded, as the command defines it, means that the model is still served but that a newer model exists in the same family. The five are offered as examples.